**My colleague says the triage-nda skill caps all NDA confidentiality at five years, trade secrets included. Is that what it does with a perpetual obligation?**

Your colleague has the general range about right but is mistaken on trade secrets. When an NDA has a perpetual confidentiality obligation, the triage-nda skill in Anthropic's Legal plugin takes the standard position of 2-5 years from disclosure or termination, whichever is later. It adds that trade secrets may warrant protection for as long as they remain trade secrets. The redline approach has two parts: replace the perpetual obligation with a defined term, and offer a trade secret carveout that gives qualifying information longer protection. A qualified legal professional should review the analysis before it is relied upon.